**Could a symlink in my upload folder let Claude upload a file from elsewhere?**

*Say `/task/uploads` has a link pointing at some other directory. Does the browser toolset just compare path strings?*

It doesn't rely on the path as written. When you pass a file policy to the beta browser toolset in the Anthropic SDKs (`BetaLocalFilePolicy` in Python, `BetaNodeFilePolicy` in TypeScript), the SDK resolves every upload path and follows symlinks while doing so. If the resolved path lies outside the upload roots, the directories you list in `upload_roots` or `uploadRoots`, the upload is refused. A link in `/task/uploads` whose target sits outside your roots is therefore rejected. The check runs on the filesystem of the process running the SDK, so it protects only a browser sharing that filesystem.